**I assumed the Canopy spec only lists looks to imitate and leaves the agent free on everything else. Is that true?**

That's mistaken, because it also lists looks to stay away from. The design references in the Canopy build plan (`prompts/canopy/BUILD_PLAN.md` in Anthropic's riv2025-long-horizon-coding-agent-demo repository, built for the AWS re:Invent 2025 demo and now archived) close with this line:

```
- Avoiding: purple gradients, generic rounded everything, "AI app" look
```

The coding agent building the Canopy project management app is therefore told to avoid three things: purple gradients, "generic rounded everything", and an "AI app" look. The plan's overview points the same way, asking for a distinctive forest-inspired color palette that avoids typical AI-generated aesthetics.